A Java service at a sheet-music marketplace lists uploaded scores through `client.beta.files`. After a move to Java SDK 2.59.0, its snapshot tests no longer match the responses, though nobody touched the calls.

The SDK releases of August 27, 2026 explain it. In Python 1.2.0, TypeScript 0.122.0, Go 1.68.0, Java 2.59.0, Ruby 1.67.0, and C# 12.44.0, `client.beta.files` and `client.beta.skills` stopped sending the `files-api-2025-04-14` and `skills-2025-10-02` beta headers. They began returning the same shapes as `client.files` and `client.skills`.

The team has two paths. It can update the snapshots and parsing code to the non-beta Files API shapes. If it needs more time, it can include `files-api-2025-04-14` on its requests, because requests that still send the beta headers keep receiving the beta shapes.